`system` and `description` are the two nullable text fields of the beta Update Agent endpoint for Claude Managed Agents on Amazon Bedrock. The first is the agent's system prompt and allows up to 100,000 characters. The second is the agent's description and allows up to 2,048 characters. Both follow the same rule: omit the field to preserve its value, or send null to clear it. This body clears the description and leaves the system prompt unchanged:

```json
{"description": null}
```